**Is "answer in under 50 words" the best way to get shorter, faster replies from Claude?**

It is less effective than the alternative. Language models count tokens, their own units of text, instead of words, so an exact word count or a word limit works less well than a limit on sentences or paragraphs. A prompt such as "Summarize this customer feedback in 2 sentences" is the better form.

You can also ask Claude directly to be concise, and if its replies are longer than you want, tell it to reduce its verbosity. Shorter output lowers latency on the Claude API because the model has fewer tokens to generate before the response is complete.